`fetch_svid` is the py-spiffe method that a Python workload calls to get a JWT-SVID, its signed SPIFFE identity token, for the Claude API. It is called on a `JwtSource`, imported from `spiffe`, which connects to the SPIRE Agent socket named by `SPIFFE_ENDPOINT_SOCKET`. The `audience` argument is a set of strings, and the result exposes the token string as `token`.

```python
from spiffe import JwtSource

jwt_source = JwtSource()


def fetch_jwt_svid() -> str:
    svid = jwt_source.fetch_svid(audience={"https://api.anthropic.com"})
    return svid.token
```